# Decision Guide: What to Expect from the entity-compliance Skill

The entity-compliance skill in the corporate-legal plugin of Anthropic's claude-for-legal repository maintains a tracker of entity filings. The skill states its own limits, and they determine which jobs belong elsewhere.

**If a filing must be submitted,** the attorney, outside counsel or the registered agent does it. The skill files nothing, and what it produces is a tracker and a to-do list.

**If a good standing certificate is needed,** it is obtained manually or through the registered agent. The skill does not pull certificates and records only when they were last confirmed.

**If the question is whether an entity must foreign qualify in a state,** the attorney answers it. The skill's health audit can list states where the company has offices or employees but where entities are not foreign qualified. It does not decide whether qualification is required, because that analysis depends on facts about business activity that the attorney must confirm.

**If a deadline is about to be relied on,** it should be confirmed first. The skill says that its filing deadline reference table is not legal advice and may not reflect current requirements.

**If the company has a complex multi-entity structure,** the skill is no substitute for a registered agent service. It notes that CT Corp, National Registered Agents and similar services have dedicated compliance teams and direct state relationships. An organization with that support can use the skill as a lightweight layer on top of the agent's data.

**If the organization is smaller and has no agent support,** it is one of the two cases that the skill says it suits best, the other being the lightweight-layer role.